Hundreds of hours of engineering effort shrink to between 10 and 20 with an internal harness built for large engineering backlogs, according to the company that runs it. The harness is DevBench, and the company is Caylent, an AWS cloud consultancy of more than 900 people. By Caylent's own count, daily Claude use had reached over 85% of staff, part of its choice to act as its own first customer before building for others.